**We rename IAM users from time to time. Can I match a Bedrock agent's creator to a user by the ARN in `created_by`?**

The ARN is the less reliable key for that. For a Claude Managed Agents agent on Amazon Bedrock (beta), a `created_by` value with `type: "iam_user_actor"` carries two identifiers. Its `arn` is the IAM user's ARN at the time of the request, and renaming the user changes the user's ARN, so the recorded value can differ from the current one. Its `iam_user_id` is the user's unique ID, which a rename does not change. Match on `iam_user_id` if your lookup has to keep working after a rename.